"If we move to the newer model, does our monthly bill go up?" The finance manager at a logistics software firm asked this after engineers proposed replacing Claude Opus 4.8 with Claude Opus 5.

The per-token rates stay where they are. Claude Opus 5 costs $5 per million input tokens and $25 per million output tokens, which is the same price as Claude Opus 4.8. Tokens are the units of text that a model is billed by: input tokens are what is sent to it, and output tokens are what it produces.

As a worked example, a job that sends 2 million input tokens and receives 1 million output tokens costs $10 plus $25, or $35, on Opus 5. The same token counts would cost $35 on Opus 4.8. The bill changes only if the number of tokens used changes.